# Code review: a shell script that exports all Bedrock agents

The script under review should print the `id` of every agent, archived or not, from Claude Managed Agents (beta) on Amazon Bedrock. The first draft made one request to this URL:

```bash
"https://bedrock.$AWS_REGION.amazonaws.com/anthropic/v1/agents?limit=500"
```

**Comment 1.** `limit` sets the maximum results per page and tops out at 100, with a default of 20. The value 500 is out of range.

**Comment 2.** One request is not enough. The response's `next_page` cursor, a string prefixed with `page_`, has to be sent as `page` on the following call. The end is signaled by `next_page` being null or omitted, so the loop must handle both cases.

**Comment 3.** `include_archived` is false by default, so the draft would skip archived agents.

The revised version:

```bash
base="https://bedrock.$AWS_REGION.amazonaws.com/anthropic/v1/agents?include_archived=true&limit=100"
url="$base"
while :; do
  resp=$(curl -s "$url" \
    -H 'anthropic-version: 2026-10-21' \
    -H 'anthropic-beta: managed-agents-2026-04-01' \
    --aws-sigv4 "aws:amz:$AWS_REGION:bedrock" \
    --user "$AWS_ACCESS_KEY_ID:$AWS_SECRET_ACCESS_KEY" \
    -H "x-amz-security-token: $AWS_SESSION_TOKEN")
  echo "$resp" | jq -r '.data[].id'
  cursor=$(echo "$resp" | jq -r '.next_page // empty')
  [ -z "$cursor" ] && break
  url="$base&page=$cursor"
done
```

**Approved details.** Each request is signed with AWS Signature Version 4 through `--aws-sigv4`, using the access key pair in `--user` and the session token in `x-amz-security-token`. The script also sends both optional Anthropic headers: `anthropic-version`, which takes a string, and `anthropic-beta`, which takes an array and here holds only `managed-agents-2026-04-01`. The cursor is treated as opaque and passed along without parsing.